Halfway through converting an agent definition, an intern named Wei has found a new home for the instructions, the tools and the model. One line of the OpenAI Agents SDK code is left over, `name="Expense Approver"`, and he can't see where the label should go.

He can delete it. In the Claude Agent SDK for Python, the counterpart of `Agent(...)` is `ClaudeAgentOptions`, and the name is not needed there because options are a config value and not a named entity.

```python
from claude_agent_sdk import ClaudeAgentOptions

expense_options = ClaudeAgentOptions(
    model="claude-sonnet-5-5",
    system_prompt="You approve or flag expense submissions.",
)
```

Names do matter for subagents, and subagent names go on `AgentDefinition`. Together with the Agent tool, `AgentDefinition` is what replaces the OpenAI Agents SDK's `handoffs=[...]`. Wei's app has a single agent, so he has nothing to name.